**Q: My email-agent listener only needs to fire on mail from one address. I can skip the AI call for that, correct?**

Correct. The listener-creator skill in the email-agent demo of Anthropic's claude-agent-sdk-demos repository says a listener, meaning a TypeScript file that reacts to email events, should use simple filtering in three situations: checking an exact sender or recipient, doing basic pattern matching on email fields (for example "from specific domain"), and handling identity-based triggers (for example "all emails from X person").

A sender check in the handler is a single line:

```typescript
if (!email.from.includes("example@email.com")) return;
```

Once the listener has to judge what a message means, such as whether it is urgent, the skill tells Claude to use AI through `context.callAgent()` instead.